**We've been on the same self-hosted Claude Managed Agents release for a while. I added a setting that's documented for self-hosted servers, spelled correctly, and the server rejects it. Is the documented setting wrong?**

When a self-hosted Claude Managed Agents server rejects a setting that Anthropic documents for self-hosted use, the remedy is to upgrade the server. Follow the upgrade procedure, including the backup it calls for. On Docker Compose, remember that an upgrade replaces `docker-compose.yml`, so repeat your edits in the new release's file before you start its stack. Until you upgrade, take the rejected key out of the YAML settings file, because the server doesn't start while the file holds a key it doesn't know.